**Anthropic-managed git + GitHub Enterprise Server: supported?**

Not yet. The Anthropic git proxy, also called Anthropic-managed git, has Anthropic serve clones, fetches and pushes for sessions on a Claude Code self-hosted runner. It serves a session only when all of that session's repositories are on github.com, and it doesn't support GitHub Enterprise Server yet.

On a runner with the git proxy on, a session that includes a repository on another git host fails to start, even if its other repositories are on github.com. For those sessions, use a runner without the proxy that reaches your git host with its own credentials, which works with any host. Self-hosted environments are in public beta on Team and Enterprise plans.